**`messages` for a summary-only thread**

`messages` in the SDK thread helper's params can be replaced to continue a Claude message thread (beta) from a compaction summary alone. This applies to compaction at a token threshold on the Claude API, Claude Platform on AWS, and Claude in Microsoft Foundry. Confirm that the `compaction` block's `content` is not `null`, set `messages` to one `assistant` message holding only that block, and start a new thread from the params. When the response's `stop_reason` is `"refusal"`, the helper has taken back the messages given to that call, so put them in your next request.